In a dispatch app for tow-truck drivers, a slightly slower job summary is better than a spinner. When accelerated Claude capacity runs out, the developer wants the summary to arrive at normal pace.

Fast mode (`speed: "fast"`) has a rate limit separate from standard limits, so the app can catch the rate limit error and resend without that parameter. In Python on the Claude API:

```python
params = dict(
    model="claude-opus-5-5",
    max_tokens=1024,
    messages=[{"role": "user", "content": "Summarize this job"}],
)
try:
    message = client.with_options(max_retries=0).messages.create(speed="fast", **params)
except anthropic.RateLimitError:
    message = client.messages.create(**params)
```

Here `max_retries=0` skips automatic retries, including those for overloaded and internal server errors. On Claude in Microsoft Foundry the deployment sets the speed, so the resend goes to a standard model deployment, such as `claude-opus-5-5` instead of `claude-opus-5-5-fast`. Either fallback misses the prompt cache.